**Q: Opened my Claude Science chat on an iPad. The result is just a flat image. Broken?**

It isn't broken. On a phone or tablet, a Claude Science result in Claude appears as a picture of the result or as its text. You don't get the interactive viewer there, which is the panel that lets you explore scientific results beside your chat.

To explore the result, open the same chat on a computer and select the result in Claude's answer. What you saw on the tablet is the expected behavior for those devices.